A travel-planning agent built on the Claude API needs a dozen back-and-forth steps to draft one itinerary. It asks for the traveler's saved preferences, then pages through hotels a few at a time, then asks to sort them. No single step is slow, but the total is.

The wait here comes from many model calls in one agent loop, and four levers address it. The developer can prefetch what the application already knows, handing over the preferences at the start. The hotel tool can return more per call. Mechanical steps such as sorting can move into code. Programmatic tool calling is the fourth option for this shape of workload.

Two of these carry a catch. A prefetch can delay the first visible output, which the traveler may notice. Bigger pages of hotel results add input tokens. The project's eval and a timing comparison show which changes are worth keeping.